Stopping Claude from mistaking your own directions for prompt injection comes down to relocating them. Take the instructions out of the tool's output and leave only data in the `tool_result` block that returns that output on the Claude API. Then deliver the directions through a different channel: send them in a `user` turn that follows the `tool_result` block, or, if the model supports the feature, use a mid-conversation system message.